Marcus tests software for an outdoor-gear shop. He finds that customer reviews go to the assistant exactly as written, and that anything a shopper says can be saved and recalled in a later visit with no check. He wants an established fix for both.

The `anthropics/commerce-agents` reference addresses each one, and the `/review-commerce-agent` command in the commerce-builder Claude Code plugin lists them as conversion rows.

Third-party text is sanitized, fenced and capped instead of being read as-is. The code is `Fence` in `commerce_common/fencing.py` together with the role's own `fencing.py` (shopping or merchant), and rules 1–4 of the commerce-trust-safety skill cover it.

Remembered facts are schema-validated and pass through one write filter. That lives in `commerce_common/memory.py` and is covered by commerce-trust-safety rules 12–15. Marcus can pick either row, or both, for conversion.